**How does `auth.claude.com` know that my pushed authorization request is for Linked billing, and which customer it concerns?**

Two fields mark the request as Linked billing, a Claude Platform OAuth beta feature: `connection_type` set to `organization_shared` and `connection_auth_target` set to `platform`. The customer is named by `user_profile_id`, the ID of the user profile that stands for them in your organization. The request also sends the response type, your client ID, your app's registered redirect URI, the scope, and `state`. As a Python dictionary:

```python
{
    "response_type": "code",
    "client_id": "clid_01ABcDeFgHiJkLmNoPqRsTuV",
    "redirect_uri": "https://app.example.com/claude/billing/callback",
    "scope": "billing:attribution",
    "connection_type": "organization_shared",
    "connection_auth_target": "platform",
    "user_profile_id": "uprof_01HV9Z",
    "state": state,
}
```

Replace the client ID, redirect URI, and profile ID with your own. The full body sent to `https://auth.claude.com/v1/oauth/par` also needs the PKCE code challenge and client assertion fields.